**Worked example: scoping a news-monitoring agent with launch-your-agent**

Suppose a founder runs the launch-your-agent skill in Claude Code and describes a pipeline: gather industry news, write a digest, then post it to a team channel. This hypothetical case shows how the skill's rules for Claude Managed Agents apply.

At Q1, which asks what the founder would like to build, the skill has Claude pose one open follow-up before proposing anything. The job qualifies because it involves judgment and tool use, and its inputs are obtainable. The answer supplies the agent's `name`, the core of its `system` prompt, and an archetype; of the four available (ops chore, research-analyst, product probe, customer-facing worker), research-analyst fits. That the job repeats matters only later, at Q5, when cadence is decided.

Because the founder described several jobs, the whole pipeline is captured but only stage one is built that day. A primitive such as an MCP connector enters v0 only if the core job needs it and it can be wired now. If the digest works without the connector, it goes into NEXT-DIRECTIONS, the numbered plan of later increments, as v1 with its mechanism stated.

With the job understood, the "Outcome & evals" step begins. Q2 fills in the Outcome's `description`, a markdown rubric and `max_iterations`. The skill pushes past "a useful summary" to "a markdown file with the 5 most important items, each with a link and one line of why". It wants 3–6 explicit criteria that can each be graded independently, because vague ones produce noisy grading.

News changes, so known-good answers would age out. The rubric therefore serves as the eval, and the first verified output is saved at close as `evals/case-01/expected.md`, a regression baseline for the next version rather than a lasting golden answer.